**What was the "agent battle" at Code w/ Claude 2026 Tokyo?**

The agent battle was billed on its Code w/ Claude 2026 Tokyo session page as a "head-to-head agent build-off on a shared game harness." A harness here means the common game setup that every participant's agent runs on. The format, as described, had participants build an agent and then submit runs. Scores from those runs, along with a live feed of the game, were to stream to a leaderboard on the big screen. The aim was competitive, and the description ended with a challenge to attendees: "Can you build the top-performing agent in the room?"